**Q: Checking my notes on Claude's ClinicalTrials.gov connector: six tools total, with sponsor lookup separate from the general trial search?**

Your notes are correct. The Clinical Trials Connector, which gives Claude access to ClinicalTrials.gov, lists six tools, and `search_by_sponsor` appears as its own tool alongside `search_trials`. The full set is:

- `get_trial_details`
- `search_by_eligibility`
- `analyze_endpoints`
- `search_investigators`
- `search_trials`
- `search_by_sponsor`

Four of the names begin with `search`: `search_trials`, `search_by_eligibility`, `search_investigators` and `search_by_sponsor`. The remaining two are `get_trial_details` and `analyze_endpoints`.